A harness effect is the likely explanation when a code-review harness tuned for an earlier model shows lower recall on Claude Opus 4.8. Recall here means the share of real bugs that get reported. The harness prompt may say "be conservative," "don't nitpick," or "only report high-severity issues," and Claude Opus 4.8 might follow such wording more faithfully than earlier models did. It can identify a bug, decide that the bug falls below the stated bar, and leave it out of the report. That pattern is probably not a capability regression.